# Load or organization state: why a local session request returns 503

Local sessions are sessions that run on users' machines, and the Compliance API serves them through list, retrieve and messages endpoints. A 503 from these endpoints can come from general load, or from something particular to the organization that ran the session. The difference decides whether a quick retry is worth making.

Most Compliance API errors are matched on status code and `error.type`. That method fails here, since `overloaded_error` is the type of all four local session 503s. A client has to look in the message for one of four phrases: `index is temporarily unavailable`, `Captured content`, `retention overrides` or `tags of one or more sessions`.

The clearest load case is "The local-sessions index is temporarily unavailable. Try again shortly." Session listings are out of reach for a short time because of load or a backend condition, and the error is transient.

The retention overrides body sits at the other end. Some retention or data-handling setting applies to one or more of the requested sessions, and the API has not yet been able to evaluate it. Load is not the cause; the organization's data and settings are. The list endpoint words it `for this page`, while retrieve and messages say `for this session`.

The final sentence of the message reflects this split. `Try again shortly.` ends the index body and the captured content body, and both are retried with exponential backoff and an unmoved `page` cursor, because no data came back. (The captured content body can become persistent when a customer-managed encryption key is unusable.) `Try again later.` ends the retention overrides body, which can last for an extended period, so a walk through pages should not stay open waiting for it.